**How long an unconfigured hook callback may run**

1.5 seconds is the tightest default for Claude Agent SDK hooks: it is the SessionEnd timeout budget, which governs `SessionEnd` callbacks (available as SDK callbacks in TypeScript only). Next comes 10 seconds, allowed for `MessageDisplay`. Four events get 30 seconds: `PreModelSwitch`, `PostModelSwitch`, `UserPromptSubmit` and `Interrupt`. For most events the allowance is 600 seconds. Claude Code falls back to the 10, 30 and 600 second per-event figures whenever the callback's `HookMatcher` has no `timeout` set.